**Pointing a Claude Code plugin at a packaged MCP server**

To have Claude Code fetch a packaged MCP server for a plugin, give the manifest the package's address:

```json
{
  "mcpServers": "https://example.com/server.mcpb"
}
```

Claude Code downloads it, unpacks it into the `mcpb/` directory beneath the plugins root, and takes the server config from the unpacked contents. A package stored in the plugin, like `"./bundle.mcpb"`, skips the download and is otherwise handled identically. Validation accepts only two endings for either form, `.mcpb` and `.dxt`. These values are the MCP bundle URL and MCP bundle path shapes of the `mcpServers` key in `plugin.json`.